`anthropic-workspace-id`, a Claude API response header, reports the workspace that the request's credential resolved to:

```http
anthropic-workspace-id: wrkspc_01AbCdEfGhJkLmNpQrStUvWx
```

The header is present even when that workspace is the organization's default workspace. Its companion response header, `anthropic-organization-id`, holds the ID of the organization that the credential belongs to.